The Eon plugin for Claude includes a connector that is also named Eon, and it connects to mcp.eon.io. In the "What's included" list on the Claude marketplace page, this connector appears first, ahead of the plugin's five skills. The plugin as a whole is the Eon MCP server, which exposes Eon's AI agent tools and skills for multi-cloud backup, recovery, inventory, and onboarding.